A custom tool becomes reachable from the Python that Claude runs in a code execution container only when its definition permits that caller. When nothing is specified, the Claude API defaults to `["direct"]`, guiding Claude to call the tool directly. For programmatic tool calling, the definition gains one line:

```python
"allowed_callers": ["code_execution_20260120"],
```

The `allowed_callers` field shapes how the tool is presented to Claude; it does not hard-block direct calls, so do not treat it as a security boundary.